The maker of a Claude-based research assistant sees accuracy climb after a prompt tweak but can't tell what it did to speed and cost. The `/claude-api hillclimb` loop, which re-runs a fixed eval after each change, puts these side by side in a status table with one row per round. Round 0 is the baseline.

| round | change (one line) | test | train | s/turn | out toks | tool calls | $/run | spend |
|---|---|---|---|---|---|---|---|---|
| 0 | baseline | 0.62 | 0.60 | 19.8 | 480 | 3.1 | $2.60 | 2.60 |
| 1 | when-to-search rule | 0.70 | 0.73 | 19.5 | 492 (1.0×) | 4.2 (1.4×) (up) | $2.97 (1.1×) | 9.70 |

Rows after the baseline show output tokens, tool calls and `$/run` with a multiplier relative to baseline. In this example, tool calls rose from 3.1 to 4.2, or 1.4×. A line below the table names the best round so far and the next change to try, such as "Best so far: round 1 (test 0.70)."